Priya builds a document-management product with a remote MCP server that already works as a Claude connector. She pasted the server's URL into Claude, asked it to save a PDF through her new tool, and no file arrived. Her server logged no error.

She needs file transfers, which use the experimental MCP extension `io.modelcontextprotocol/files` (expect breaking changes). Claude transfers files only for connectors added from the Connectors Directory, and adding a server by URL doesn't link it to a listing. To test with Claude, Priya needs a published directory listing with hosts that Anthropic has approved, and she gets a listing by submitting her connector. She then opens https://claude.ai/customize/connectors/yours, removes the connector that she added by URL, and adds it from the directory. Her Claude account must also be one that has file transfers.